# Ranking Language Compared With Neutral Language: The Small-Business Plugin's Vocabulary

The connector neutrality rule (`shared/connector-neutrality.md`) in Anthropic's small-business plugin holds that connectors in the same category, such as two ledgers or two CRMs, are peers. It backs this with two word lists that apply between same-category connectors.

**Words to avoid.** There are ten: default, primary, takes precedence, fallback (as a vendor label), alternate, alternative, lesser, backup path, the one most owners use, and preferred.

**Phrases to use instead.** There are four: "whichever is connected," "the connected ledger," "a ledger (MYOB, NetSuite, QuickBooks, Xero, or Zoho Books)," and "the one the owner named as source of record." The source of record is the connector the owner picks, for a given run, to supply any figure that must come from a single place.

Two cases show where the line falls.

The first concerns the word "fallback." It is on the avoid list only as a label for a vendor. The plugin's router, which matches a plain-English request to a skill, prefers whatever is connected under its Step 5 rules. When a category has nothing connected, the neutrality rule has the router name the category and the fallback, and not a vendor to go and buy. A fallback can thus be named, provided no vendor is called one.

The second concerns statements about limits. A skill built for one country's tax regime says so, following `shared/currency-and-locale.md`. The rule classes this as a scope statement and not a vendor ranking, so honesty about scope stays as it was and the avoid list gives no reason to drop it.